**Reconstructing an agent's full setup from its transcript**

*I'd like to see exactly how a Cowork session was configured: instructions, tools on offer, MCP servers, reasoning. Will the Compliance API transcript give me all of it?*

It won't. Local session transcripts, which cover sessions on users' machines in Claude Enterprise organizations, never include thinking blocks, tool definitions, MCP server configuration, or the request's system prompt. The tool calls that Claude made are still returned.

For the system prompt you get a stand-in message whose text is `[system prompt content not shown]` and whose provenance is:

```json
"provenance": {
  "type": "synthetic_marker"
}
```

That marker normally appears once for each session. A session with no available content carries no marker, so your parser shouldn't require one.